Jonas's team runs on Google Cloud and keeps its Anthropic administration scripts in Go. Before hand-writing HTTP requests for the data settings that Google manages, he checks whether his SDK version, 2.14.0, is simply too old to include them.

It is one release short. Version 2.15.0 of the Anthropic Go SDK (anthropic-sdk-go), released on 2026-11-24, added Google-managed data controls in two places: for Google Cloud projects and for user profiles. Upgrading to 2.15.0 or later lets Jonas work with those controls through the SDK instead of maintaining raw requests. The same version added support for compliance review cases, notices and items, so a Go program that works with any of those three also needs 2.15.0 as its minimum version.